**Q: I've always matched intercompany lines with VLOOKUP on the reference field. Shouldn't I just tell Claude Cowork to do the same?**

A fuzzy match is the better request. References never line up perfectly across entities, and a VLOOKUP drops the near-misses where the two sides almost agree. Fuzzy matching, meaning matching on close rather than identical values, catches those pairs. In a Claude Cowork reconciliation prompt, specify the matching method explicitly, for example:

```
fuzzy-match by amount and reference
```

That instruction names both the method and the two fields to compare. Cowork then sorts the remaining differences into the categories you give it, such as timing, rounding, and true breaks.